A QA engineer has a folder of browser test scripts and wants to run them against a Chrome instance that is not on her laptop. She needs her code to dictate every step, rather than handing a goal to an agent.

The TinyFish plugin for Claude covers this with `tinyfish-browser`. The component creates a remote stealth Chrome session with TinyFish and controls it over CDP. It is intended for tasks that need programmatic browser control from code, and the TinyFish listing names writing or running Playwright, Puppeteer or Selenium scripts as the cases. This differs from the plugin's `tinyfish-automation` component, which is a goal-driven agent acting on websites in a live cloud browser. Since the engineer's scripts already define the steps, `tinyfish-browser` is the component that suits her.